A caption for a static Instagram feed post can be written or revised against five elements: a first line that is effective, a body that is readable, a call to action (CTA) that is truthful, hashtag suggestions that are appropriate, and a destination that matches. Drafting or improving captions with those elements is the listed job of instagram-caption-cta, one of the 12 skills in Instagram Posts Skills - Automations.app, a Claude marketplace plugin.